A pharmacist with an idea for a small software company wants one reading that follows a startup from first notion to growth, updated for a world where AI does much of the work. She has found plenty of older advice and suspects it no longer matches how companies get built.

Anthropic's guide "The Founder's Playbook: Building an AI-Native Startup," published on claude.com, is written for that question. It remaps the four core stages of the startup journey for 2026: Idea, MVP (minimum viable product), Launch and Scale. For each stage it examines three things: what the stage looks like when AI is core to a company's technical and organizational development, which tools are right for that phase, and how founders who use those tools are compressing their timelines. The pharmacist can begin at the Idea stage and read forward as her company moves through the other three.